A developer is designing the chat history table for a plant-care app, where people upload leaf photos and Claude calls a watering-schedule function. The first draft stores one string per message and has nowhere to put photos or function calls.

Claude API messages hold arrays of content blocks, so the table should keep an array per message. The blocks include `text`, `image`, `tool_use` and `tool_result`. The role determines what goes where. A `user` message carries client content, such as the question and the leaf photo, and also `tool_result` blocks, which hold the output of a tool your code ran. An `assistant` message carries AI-generated content and `tool_use` blocks, which are Claude's calls to tools. The watering function's output therefore belongs under `user`, although no person typed it.